**Q: I found `trajectory/scores.tsv` after building a `/claude-api hillclimb` report on one machine. Our other machine only has the lite builder. Will the file be missing there?**

No, you'll get it on both. The claude-api skill's eval hill-climbing workflow has two report builders: `build-report.mjs`, the full viewer, and `build-report-lite.mjs`, the fallback used when the full viewer isn't on disk. Their HTML output differs considerably, with charts, transcript comparison and diffs in the full one and a summary table with per-case rows in the lite one. Writing `trajectory/scores.tsv` is something they share, so the file appears whichever builder you run on the flow.